`starting_at` on each row of the Claude API's beta Get Cost By Dimension response (`GET /v1/organizations/analytics/cost`) is the inclusive start of the period the row covers, given as an RFC 3339 UTC timestamp. When the request sets a time-bucket width through `time_bucket_width`, the value is the start of that row's time bucket. Otherwise it is the `starting_at` sent in the request, rounded down to the hour.